**I'm writing a parser for skill-creator output. Am I right that the execution patterns under transcript_insights are single strings and not arrays of steps?**

That's right. In the skill-creator plugin (anthropics/claude-plugins-official), the `transcript_insights` object of the post-hoc analyzer's `analysis.json` contains two string fields, `winner_execution_pattern` and `loser_execution_pattern`. Each summarizes the sequence of steps in one run: the winning run for the first field and the losing run for the second. The schema's sample writes them as arrow chains inside one string, so the winning run reads the skill, follows a 5-step process and uses a validation script.

```json
{
  "transcript_insights": {
    "winner_execution_pattern": "Read skill -> Followed 5-step process -> Used validation script",
    "loser_execution_pattern": "Read skill -> Unclear on approach -> Tried 3 different methods"
  }
}
```